**ChatClient (Zoom Video SDK for Web)**

`ChatClient` is the feature client for messages and files in the Zoom Video SDK for Web. According to the API reference in the partner-built Zoom plugin, it has four methods: `send` delivers a message to everyone, `sendToUser` delivers one to a single user, `sendFile` sends a file and `downloadFile` downloads one. Two events go with it: `chat-on-message`, carrying a `ChatMessage` when a message is received, and `chat-privilege-change`, carrying `{chatPrivilege}` when the privilege changes.

```
send(message)                   → ExecutedResult
sendToUser(userId, message)     → ExecutedResult
sendFile(file, receiverId)      → ExecutedResult
downloadFile(fileUrl, options)  → ExecutedResult
```